A Claude Enterprise member who was given the "Custom" role can lose it at the next full sync and return to a mapped role. That happens if "Custom" was set before group mappings were enabled and the member isn't in an identity provider (IdP) group mapped to "Custom." The cause is SCIM directory sync with group mappings, which takes ownership of every member's role.